Entering a secret by hand in claude.ai doesn't shield it from API changes. A Claude Tag Bundle stores credentials so that Claude can work with outside services from Slack, and the Claude Tag API (in beta, open only to Claude Enterprise organizations) can modify or remove those entries whether code or a person created them, as long as they aren't read-only. What grants that ability is one scope on the Enterprise Admin API key, `write:claude_tag`, so restrict how many people and systems hold a key that carries it. Reading credentials uses a different scope, `read:claude_tag`.